A user's Zoho CRM API credits are affected when Claude works in that CRM, whether Claude is querying modules, editing records, or managing workflow rules. The reason is given in the Claude marketplace listing for the Zoho CRM connector, the link between Claude and Zoho CRM: "Calls count toward your Zoho CRM API credits."